**What happens in Claude Code when a hook runs past its timeout? Is partial output used?**

It is not. When a command, HTTP, or MCP tool hook times out, Claude Code cancels the hook and throws away its output. The exception is a command hook that runs in the background with `async: true`, which isn't handled that way.

The effect on the action depends on the event. On most events, a hook that timed out renders no decision at all. `PreModelSwitch`, the event that runs before a requested model switch, is different: a hook canceled at its timeout there blocks the model switch.